**`claude_code.llm_request` span**

`claude_code.llm_request` wraps each call that a Claude Agent SDK agent makes to the Claude API. Its attributes record the model name, the latency and the token counts for that call. The Claude Code CLI, which the SDK runs as a child process, emits the span once traces are enabled with `CLAUDE_CODE_ENHANCED_TELEMETRY_BETA=1`. Tracing is in beta, so the span's name and attributes may differ in later releases.